`command-channel.md` is an example file in the Zoom plugin of Anthropic's knowledge-work-plugins GitHub repository, found at `partner-built/zoom-plugin/skills/video-sdk/web/examples/command-channel.md`. It gives complete working code for custom command messaging between participants in a Zoom Video SDK session on Web. Alongside the code, the file covers the channel's limits, the required setup order, the two events it uses and a comparison with the Linux and Windows native SDKs.